**Video analysis with Claude Opus 4.5 and Claude Opus 4.6**

Claude Opus 4.5 and Claude Opus 4.6 can be used to analyze videos. The method is to break the video up into frames and give those frames to the model as images. Both models have stronger vision than previous Claude models and perform particularly well when multiple images are in context, which is the form a set of frames takes.